A newly hired chief of staff at a manufacturer cannot get a straight answer about who owns a given piece of work, when it is due, or why it matters to the company's plans. Asana, the work management platform, identified this as the biggest challenge for teams in a world of disconnected teams and tools: coordination of work, and answering questions like who is doing what by when, and why. According to Anthropic's customer story on Asana, the platform addresses it by linking levels of work together. Teams can connect the goals set at the top of the organization to the strategic portfolios put in place to achieve them, and from there to the cross-functional projects and individual tasks that support those strategies.